**Q: What do I actually get back from `/claude-api latency-optimize` after choosing "Allow a quality drop"? One winner?**

You get options to choose from. That setting keeps faster changes in play even when they score lower on your eval, as a smaller Claude model or lower effort might. Each of those changes is reported with its eval score and its time, shown beside the score and time of today's setup, so the trade is visible for every candidate. The choice of what to apply is yours, and if you don't answer that final question, nothing is applied. Under the default, "No drop", those same lower-scoring changes would not have been kept.